A bookkeeping assistant on Claude Fable 5.2 has a live conversation stuck on a 400 after its tool list changed. The on-call developer would rather not hunt through the history and delete reasoning entries by hand.

The error, saying a `thinking` block is "bound to a different conversation", is the Claude API's history-editing check. Instead of stripping blocks in code, the request can be resent with `prefix_mismatch_behavior` set to `"drop_block"`. This is a beta feature, so it takes both a header and a field:

```
anthropic-beta: thinking-binding-controls-2026-08-01
```

```json
{"thinking": {"type": "adaptive", "block_binding": {"prefix_mismatch_behavior": "drop_block"}}}
```

Sending the field without the header produces a different 400, one ending `block_binding: Extra inputs are not permitted`. Once the conversation is moving again, the code that changes the tool list mid-conversation still needs fixing.